An empty `data` field from Claude Platform's Usage and Cost Analytics API (beta) doesn't always mean zero spend. Paired with `data_refreshed_at: null`, it means no data has landed yet for any part of the requested range. Filters can also empty the result silently: an unknown ID or a misspelled `models[]` value matches nothing and raises no error. On Claude Enterprise, a filter on `api_key_id`, `workspace_id` or `service_tier` likewise matches nothing.